Getting Claude Cowork ready for a particular job means choosing a role, installing the plugin that fits it, and connecting the tools that plugin uses, for example Slack, Google Workspace or Microsoft 365, and the role's other systems. A plugin here is a bundle of a role's skills, connectors, and slash commands. Claude walks a person through all three steps in the conversation itself once they open a new conversation, enter `/setup-claude`, and press enter.